After a weather tool answers "20°C, sunny", an application on the Claude API sends back the whole assistant message, with Claude's thinking blocks in their original order, and then a user message with the `tool_result`. That reasoning and that result get stored as cached content together, and the feature responsible is prompt caching. One warning applies: if the `thinking` setting is switched between the tool call and its result, the API returns no error, but cached messages miss.